**Q: Strongest protection against tampered agent configs?**

Immutable infrastructure with attestation, according to Anthropic's "Zero Trust for AI agents" guide. This is the Advanced tier of configuration integrity, the control that detects and prevents unauthorized changes to the configurations that govern agent behavior. It has three steps:

- Deploy agents as immutable images.
- Verify image integrity through attestation before execution.
- Replace rather than modify running agents.

In practice, a change to an agent arrives as a replacement whose image is verified before it runs, and the running agent is not edited. Advanced is the highest of the guide's three tiers and sits above version-controlled configurations (Foundation) and signed configurations (Enterprise).